**Customer-owned buckets are tied to one organization**

Customer-owned storage for Enterprise Frontier Safeguards (EFS), a beta on Claude Platform, is your own Amazon S3 or Google Cloud Storage bucket that you select for a workspace in the Claude Console. Once a workspace uses that bucket, the bucket is tied to the organization that the workspace belongs to. Treat the tie as permanent, and confirm both the bucket and the organization before you save.